**Q: What should a coding agent vendor offer for figuring out what happened after an incident?**

Look for session telemetry export, an audit API (Enterprise), and named known gaps. That is the good answer Anthropic's enterprise guide to securing coding agents, dated November 23, 2026, gives for the question "Can you reconstruct an incident?", the last of its six questions for checking whether a coding agent is enterprise ready. The guide says this capability matters for two reasons: compliance, and improving security over time. A vendor who replies "Logs are available on request" is giving what the guide classifies as the weak answer.